# Test plan for a client that interrupts Managed Agents sessions

This plan covers a client for Claude Managed Agents (beta) whose agent starts dynamic workflow runs, meaning multi-phase jobs carried out by agents in separate threads. Each case gives a setup and the behavior to check.

| # | Setup | Expected |
|---|---|---|
| 1 | Send `user.interrupt` without `session_thread_id` | The agent's turn stops |
| 2 | Send `user.interrupt` naming the primary thread | The agent's turn stops |
| 3 | Send `user.interrupt` naming a run's thread | Nothing stops |
| 4 | Session is `idle` with `requires_action`; send `user.message` | 400 |
| 5 | Session is `idle` with `budget_reached`; send `user.message` | 400 until the budget is raised or removed |
| 6 | A run thread's call awaits confirmation; cancel it | The client denies the call |
| 7 | An allowed custom tool call is waiting; cancel it | The client sends a result with `is_error` set to `true` and a reason in `content` |

**Case 4.** `requires_action` means a thread is waiting on the client. With async tools the message is usually accepted, so assert the 400 only in a setup without them. The client passes if it answers every waiting call before it sends its message.

**Case 5.** Run it twice, once with a request to stop the runs and once with a request to continue them. Both travel as a `user.message`, so an exhausted budget blocks both.

**Cases 6 and 7.** Interrupt first. A run thread's tool call might still be waiting afterward, so the client has to look for such calls and choose the cancellation that matches each one's kind.